**Q: I assumed every row of Claude's user analytics would tell me the person's RBAC group, but `rbac_group_id` isn't in my results. Is something broken?**

Nothing is broken. The List User Activity endpoint of the Claude API (`GET /v1/organizations/analytics/users`, Claude Enterprise plan) includes `rbac_group_id` only when the request was grouped by that dimension, meaning you passed `group_by[]=rbac_group_id`. Ordinary per-user rows don't have it. Keep in mind that grouping aggregates members per group, so those rows describe groups and not individuals. When the field does appear, it holds the tagged group identifier in the form `rbac_group_...`, spelled the same way the spend-limits API spells it, so the IDs from both APIs match.